**Questions and answers on authority in the Prior Authorization Review Skill**

*What is this skill?*
It is a Claude Code skill, located at `skills/prior-auth` in Anthropic's Claude for Healthcare plugin (GitHub repository anthropics/healthcare). It helps automate a health insurance payer professional's review of prior authorization requests. It takes in requests from healthcare providers, checks medical necessity against coverage policies, and prepares proposed authorization decisions, fully documented, for the professional's review and sign-off.

*Does it make the final decision?*
No. Under the heading "DRAFT RECOMMENDATIONS ONLY", the skill's disclaimers state that it generates draft recommendations only.

*Who is responsible for the outcome?*
The payer organization keeps full responsibility for all final authorization decisions.

*Can a recommendation take effect without review?*
It cannot. According to the disclaimers, all AI-generated recommendations need review and confirmation by appropriate professionals before they become final decisions.

*What can a reviewer do with a recommendation?*
Any recommendation may be accepted, rejected, or overridden, with documented justification.

*Which recommendations can the skill give?*
The README says: "In default mode, AI recommends APPROVE or PEND only - never recommends DENY." PEND is the alternative to approval, and a pended request leads to documentation requests instead of an authorization number.

*Is that behavior fixed?*
It describes the default mode. The decision logic can be configured in the skill's `rubric.md` file.